**The `/status` command in Claude Code**

`/status` is a command you run inside Claude Code to see how the session connects. It reports the provider, the base URL, and the proxy in use.

```
/status
```

The output lets you verify a corporate proxy (an HTTP/HTTPS proxy for outbound traffic) or an LLM gateway (a service handling authentication and routing to the cloud provider) once either has been configured.